Gate 2 in the QuickDesign skill (anthropics/claude-plugins-community) is the pause in which the user approves a banana edit, a Nano Banana image edit, before Seedance reference-to-video (R2V) runs. It does not apply to a talking-head UGC (user-generated-content style) segment that uses the original source reference with no edit, because nothing new has been rendered to approve. Only Gate 1, the plan summary emitted before generation, applies. Skipping the edit is still a real choice, and Claude surfaces it in that summary instead of assuming it.